A poet wants a cover image about nostalgia. He doubts that a picture built like a chart could say anything about so fleeting a feeling.

The canvas-design skill published by Anthropic in the anthropics/skills repository treats that tension as something to use. It asks Claude to embrace the paradox of using analytical visual language to express ideas about human experience. The stated aim is that the result "should feel like an artifact that proves something ephemeral can be studied, mapped, and understood through careful attention."

Two practical instructions come with it. Claude anchors the piece with a simple phrase, a few phrases or details positioned subtly, and it uses a limited color palette that feels intentional and cohesive. For the poet's cover, that points to few colors and perhaps a short line placed quietly within the composition.